Recurring jobs get a flexibility that individual Claude Managed Agents sessions don't. A session's choice between waiting on tool calls and working through them is fixed at creation, while a scheduled deployment can revise it by update. The new value is copied into the session of the next run and applies from there. Enabling it triggers the model support check, and so does swapping the deployment's agent while it remains enabled. The field being copied and checked is `async_tools`.